Splitting a game-localization pipeline into one helper request per language made it faster, but the Claude API bill went up. The developer had been comparing only the coordinating agent's spend against the studio's cost limit.

These helpers are subagents: separate concurrent requests, each with its own context, that hand back only their result. Two things can make them more expensive. Every subagent reads its own context, so a style guide given to eight helpers is read eight times. And requests sent at the same moment do not share a prompt cache, so launching all eight together does not let them reuse one another's cached prompt.

The cost limit has to be applied to the whole configuration. The developer should add the main agent's cost to that of all its subagents and compare the total with the studio's limit.